**Desktop 3P pages and Code sessions after managed settings are removed**

The fields on the Enterprise Admin Console's **Desktop 3P** pages determine whether a rule survives in Claude Desktop's Code sessions once Claude Code managed settings come off a computer. After the removal, the rules from those managed settings stop applying in Code sessions unless a **Desktop 3P** field sets them. There is one more path on Claude Desktop 19.56994.0 or later, where restrictions in the JSON on the console's **Claude Code** page also keep applying in Code sessions.